Capturing how each organization interacts is the job that one workplace messaging company gives to agent memory. The company said that much of its work is making sense of fast-moving, messy conversations between teams and their agents, and that memory let it stop building memory infrastructure and concentrate on its product. That company is Ando, which is building its platform on Claude Managed Agents.